An engineer at a design agency, Leila, is writing a tool that lets project managers post status notes to Zoom chat under their own names. Her Zoom Marketplace app exists and she has its credentials. Her question is what to code next and which call actually sends a note.

Her tool is a user-type Zoom Team Chat integration, the kind that uses the Team Chat API and whose messages appear as the user. The Team Chat get-started guide in the Zoom plugin of Anthropic's knowledge-work-plugins repository tells her to implement the OAuth code flow, since this type authenticates with `authorization_code` (User OAuth). She then sends messages by calling this endpoint with a bearer token:

```
POST /v2/chat/users/me/messages
```

The guide refers to `examples/oauth-setup.md` and `examples/send-message.md` for these steps.